**Q: If I switch models halfway through a Claude Code session, do I lose everything we've discussed and have to start over?**

No. Claude Code lets you change models mid-session with `/model`, and the conversation is kept. A common pattern builds on this: plan with Opus, then execute with Sonnet. For example, you could work out the approach to a refactor with Opus, which offers deeper reasoning, then run `/model`, choose Sonnet, and carry out the agreed steps at a lower cost per turn. The versions you can choose from change over time, and `/model` lists those available to your account.